Some businesses built on Claude have prompts they don't want a customer to see. Placing safety data in a bucket the customer holds works against that goal: the customer's team can read records there that reveal part of the text, and a customer who also sends requests might infer added text such as the system prompt, tool definitions, and tool results. Under Enterprise Frontier Safeguards (EFS), the way to keep prompts from a customer is for the business to be the bucket holder.